**Why newer Claude for Government keys have a different prefix**

An administrator comparing keys from the organization admin portal may notice that recent ones begin differently from older ones, even though the older ones continued to function. The same administrator may also find no page labeled **Compliance API** there. Both observations trace to Claude for Government release 2026.11.10.2, which turned that page into **Admin API keys**.